On a developer tools team, Sanjay is wiring an editor plugin to fetch a reusable code review template from a Model Context Protocol (MCP) server. He wants the company gateway to see which template is requested, and wonders whether the language argument belongs in the header too.

With MCP proposal SEP-2243, created 2026-02-04, a `prompts/get` POST on the Streamable HTTP transport puts the prompt name from `params.name` into `Mcp-Name`. The `language` argument does not go into that header:

```http
POST /mcp HTTP/1.1
Content-Type: application/json
Mcp-Session-Id: 1f3a4b5c-6d7e-8f9a-0b1c-2d3e4f5a6b7c
Mcp-Method: prompts/get
Mcp-Name: code_review

{
  "jsonrpc": "2.0",
  "id": 3,
  "method": "prompts/get",
  "params": {
    "name": "code_review",
    "arguments": {
      "language": "python"
    }
  }
}
```

SEP-2243 is Final and preserved as history, so Sanjay should confirm against the current MCP specification.